Priya runs a market-research tool in which one lead agent farms work out to three helper agents. Her progress panel listens to each helper's stream, yet it never shows a helper being started, given a job or handing back results.

Those moments are reported elsewhere. In a Claude Managed Agents multiagent session (beta header `managed-agents-2026-04-01`), the coordinator runs on the primary thread, and three coordination events appear only on that thread's stream, the session-level stream:

- `session.thread_created` fires when a child spawns and carries `session_thread_id` and `agent_name`.
- `agent.thread_message_sent` fires when the coordinator hands off a task and carries `to_agent_name`.
- `agent.thread_message_received` fires when a child reports back and carries `from_agent_name`.

With the Python SDK:

```python
BETAS = ["managed-agents-2026-04-01"]
with client.beta.sessions.events.stream(session.id, betas=BETAS) as stream:
    for ev in stream:
        if ev.type == "session.thread_created":
            print(f"spawned {ev.agent_name}")
        elif ev.type == "agent.thread_message_sent":
            print(f"task sent to {ev.to_agent_name}")
        elif ev.type == "agent.thread_message_received":
            print(f"{ev.from_agent_name} reported back")
        elif ev.type in ("session.status_idle", "session.status_terminated"):
            break
```